**An attestation we'd been tracking with a row 10 placeholder vanished from the Compliance API's Security posture response. Close it? Tell anyone?**

A row 10 placeholder stands in for an attestation with no matching stored Activity Feed activity. Resolve it after two runs in a row do not show the attestation, and flag that for review. Skip the flag in three cases: a newer stored activity explains the change, an unresolved row 10 mismatch for the same control explains it, or both runs show `descriptive`. Some runs are ignored: one that did not read the organization (a 404, or calls failing after retries) or that shows `not_evaluated` neither counts toward the two runs nor restarts them.